# `it isn't offered yet through a gateway or proxy`

`it isn't offered yet through a gateway or proxy` is a reason Claude Code gives for starting without Code Mode, the experimental feature in which Claude writes JavaScript that makes tool calls. In three situations the answer is to turn off Code Mode so the line stops appearing: your administrator set up the gateway, you need the gateway, or you use Claude for Government. In any other case, remove the gateway's settings and key, connect directly, and start a new session. `HTTPS_PROXY` can remain set.